**Q: I'm new to the Claude API. Which headers can I send when getting a Claude Tag Slack channel, and what values should they have?**

The beta Get Slack Channel endpoint (`GET /v1/organizations/claude_tag/slack_channels/{id}`) lists two headers, both marked optional. `anthropic-version` is a string, and `anthropic-beta` is an array of `AnthropicBeta` values. Anthropic's example request sends both, with these values:

```
anthropic-version: 2026-10-21
anthropic-beta: experimental-claude-tag-2026-10-21
```

The same date, 2026-10-21, appears in both, but they are separate headers with different values, so copy each one exactly. The example also authenticates with an `Authorization: Bearer` header that carries the API key.